**Dropping the bookkeeping from a Python Claude agent**

Much of a manual Claude API agent in Python is bookkeeping like this, repeated while `response.stop_reason == "tool_use"`:

```python
messages.append({"role": "assistant", "content": response.content})
messages.append({"role": "user", "content": tool_results})
```

Before those lines, the loop also has to assemble each `tool_result` block and catch tool exceptions with `try/except`. A developer who would rather not maintain any of that can let the SDK do conversation management, result formatting and error wrapping internally. The feature for this is the tool runner, called in the Anthropic Python SDK as `client.beta.messages.tool_runner()` on the beta messages client.